**How long will our sister organization's key keep working from the sandbox?**

*We're planning next year's sprints. A summarizer script in our Managed Agents cloud sandbox (`limited` networking) hits the Messages API with a key from our second Claude organization. It works fine now. When should we schedule the rewrite?*

Schedule it to finish before December 14, 2026. Up to that date, the Claude API still accepts many of the calls that the limited-sandbox restrictions cover, and a Messages API call made with a second organization's key is one of them. That explains why your summarizer succeeds today. Once the restriction applies to it, the same call returns a 403 error. The work itself is to find the affected calls and move them out of the Managed Agents (beta) sandbox.